Proper server-sent events (SSE) resuming logic is what keeps an older Model Context Protocol client working against a newer server that closes Streamable HTTP connections at will. Such a client should see the disconnect as equivalent to a network failure, and the `retry` field the server may send is standard SSE. This conditional compatibility claim, for the "Old Client + New Server" case, appears in SEP-1699, created on 2025-10-22. Current requirements are in the MCP specification rather than in that Final proposal.